**We require Bash sandboxing through managed settings. Does that mean everything Claude Code does is now contained?**

It doesn't. Bash sandboxing has the operating system restrict where Claude's shell commands can write and which websites and servers they can reach, and some parts of Claude Code operate outside that. Claude's file and web tools, command hooks, local MCP servers, and certain other processes all run beyond the file, host, and credential limits in your organization's policy. They need controls of their own: permission rules for the file and web tools, the `allowManagedHooksOnly` key for command hooks, and managed MCP for local MCP servers. Plan these alongside the sandboxing policy, and keep in mind that Bash sandboxing isn't a security boundary.